**Keeping shell commands confined when the script asks for an exception**

Tomás maintains build tooling for a game studio and lets Claude Code work in auto mode, where a classifier does the reviewing. He notices that the script Claude wrote asked to run one shell command without the usual confinement, and he wants every command to stay inside.

He is using Code Mode, the experimental Claude Code feature in which Claude writes JavaScript that makes tool calls. Such code can request that a shell command run unsandboxed. Turning on strict sandbox mode keeps commands in the sandbox even when the code makes that request.

Auto mode doesn't give him a second check here. Its classifier reviews the code that makes the request, and the command gets no separate review of its own. Strict sandbox mode concerns shell commands only; the JavaScript and its file, web, and MCP tool calls run outside the sandbox.